Dev Seth, Manager, Product Engineering at the voice agent platform Vapi, compared models on the work of Composer, Vapi's AI agent: "The accuracy gap between Claude and the other models we tested widens with chain length and tool specialization." He explained that Composer often picks the right tool, chains a dozen of them in the right order, and tunes an assistant's settings across many interdependent configs. According to Seth, Claude got the full chain right far more often. His comments in the Vapi case study do not specify a Claude model version.